A reviewer on the Anthropic SDK for TypeScript repository asks which versions of the SDK's own dependencies end up in the sample projects of the ecosystem tests. Those projects use different package managers, and he suspects each might resolve something different.

The runner prevents that with a step in the middle of installation. It begins with a frozen install from the project's lockfile and ends by adding the SDK tarball, `../.pack/anthropic-ai-sdk.tgz`. Between those two steps it overrides the SDK's own dependencies in the temp copy's `package.json`, using tarballs of the copies in the repo's `node_modules`. Every project therefore gets the versions that the root `pnpm-lock.yaml` pins. The override is written to the temp copy from which each project runs.